An industrial engineer wants the plant's machines mapped in the daily report and has the facilities team's DWG file, which shows the ground floor and a mezzanine. Two limits of the floor view in Claude for Manufacturing's daily-production-report skill apply. First, the floor view, which redraws the plant floor as a schematic with each machine's figures on it, takes no DWG or other CAD input. The skill tells Claude to say so and ask for a PDF or image export instead. Second, a layout holds one floor. When a drawing shows several floors or a mezzanine, the skill has Claude say so, ask for one floor at a time, and set up the main floor first. Only the main floor is supported; other floors are not supported yet. The engineer therefore exports the ground floor alone as a PDF or image and attaches that.